**From 4,934 to 1,774 input tokens in one turn**

Between turn 16 and turn 17 of a support-ticket agent's run, per-turn input fell from 4,934 tokens to 1,774. The Claude Cookbook reported these figures on November 24, 2025. What happened in between was the run's first compaction, in which the accumulated history gave way to a summary. The agent ran on the beta tool runner of the Anthropic Python SDK (`client.beta.messages.tool_runner`, SDK 0.74.1 or later), and the setting responsible was `"context_token_threshold": 5000` inside the `compaction_control` parameter. That mechanism is SDK-based; the recommendation for Opus 4.6 is server-side compaction.